An operations manager signing off on an automated earnings process asks what has to be confirmed before any analysis of a company's results begins. She wants a gate with specific items.

The workflow of the earnings-analysis skill, in the earnings-reviewer plugin of Anthropic's anthropics/financial-services repository, has a mandatory verification checklist, and it tells Claude not to proceed until every item is verified. Today's date must be written down. An active search must have been made using "latest earnings" or "most recent earnings." The earnings release date must be found and confirmed to be within 3 months of today, by doing the math.

The remaining items concern evidence. The quarter must not be assumed from today's date alone, the actual press release confirming the quarter or period must be visible, and the earnings materials must have been opened and read, not just assumed to exist.